**I'm designing a warehouse table for Claude Enterprise cost and usage reports. Can I mark the `model` and `product` columns as required?**

Make them nullable, and do the same for `context_window`. On December 22, 2026, Claude Enterprise cost and usage reports became able to return `null` in these three fields:

- `model`
- `product`
- `context_window`

The change covers both the Usage and Cost Analytics API and the Claude Enterprise Analytics API. It applies to data from November 1, 2026 (UTC), which is earlier than the announcement date, so a backfill of November 2026 can already contain nulls. Any existing integration that reads these reports has to be updated to accept the values too.